# How to supply documents to the legal-clinic setup interview

The cold-start-interview skill of the legal-clinic plugin (Anthropic's claude-for-legal repository) builds a law school clinic's profile from what the supervising attorney provides. These steps cover the document side.

**1. Gather what the clinic has already written.** Uploads can include the handbook, filing guides, local rules, intake forms, example case files, sample motions and sample client letters. The skill tells Claude to assume that material such as a handbook, playbook, escalation matrix, style guide or jurisdiction list exists somewhere, and to request a link or a paste before asking anyone to type it from memory. For anything longer than a sentence, the default ask is "Paste a link or a doc, or give me the short version".

**2. Answer each upload request in one of three ways.** Paste the contents, share a file path, or say "skip for now."

**3. Know what a skip costs.** A skipped upload is flagged as a gap in the practice profile so that it can be filled later, along with a note that `/ramp`, `/draft` and `/client-letter` will be thinner or fall back to defaults.

**4. Do not expect setup to find context elsewhere.** The profile is built fresh from your answers and the documents uploaded during the interview. Personal Claude history, other conversations and the home-directory CLAUDE.md are not read. If you named your school or practice area earlier in the same conversation, Claude is instructed to ask before folding it in. Nothing reaches the configuration unless you type it or approve it.